**Using message threads on the Claude API. Refusal happened, thread's dead, every new turn gets declined. Fix?**

Start another thread. That's the recovery step when a message thread has had a refusal (a response whose `stop_reason` is `refusal`) and each later turn is declined too.

The pattern comes from the declined turn still being part of the conversation: as long as it's there, the same model keeps refusing what follows, so adding more turns to the existing thread gets you more refusals. For conversations in general, the options are to remove the declined turn, rephrase it, or continue on the model that answered the retry. In a message thread, the way out is a fresh thread.